**Q: In the Claude Code VS Code extension, choosing "allow more" on a permission prompt is mouse-only, isn't it?**

Not since Claude Code 2.1.334. That release added a keyboard shortcut for the "allow more" answer of a permission prompt in the places where the prompt previously asked for a click. Press Ctrl+Shift+Enter, or Cmd+Shift+Enter on macOS. The same change in 2.1.334 also made the prompt's ignored-key notices reach VoiceOver sooner.